**Can I turn thinking on just for the retry to Claude Opus 4.8?**

*Plan: leave `thinking` off my normal requests, then add it when a refusal sends me to Opus 4.8 with a credit token. Sound OK?*

That breaks the credit. Adding `thinking` only on the retry fails the fallback credit token's match. Omitting it has a cost as well, because Claude Opus 4.8 runs without thinking when the field is absent. The way to get both thinking and the credit is to set the field from the start, on the first request as well as the retry:

```json
"thinking": {"type": "adaptive"}
```

Both requests then carry the same `thinking` value, and Claude Opus 4.8 keeps thinking when it takes over.